Naming an environment on a GitHub Actions job determines the subject of its identity token. With `environment: agents-prod`, the `sub` claim reads `repo:<owner>/<repo>:environment:agents-prod`. A job that runs the `ant` CLI's `ant apply` against the Claude API through Workload Identity Federation needs a rule that accepts this subject, and the rule field to match it is `subject_prefix`. To avoid supplying a workspace ID in the token exchange, limit the rule to a single workspace: the one that `claude-lock.json` records.